Stock calculations can be trusted only when the underlying sales and stock data holds certain required fields, whether that data arrives from Shopify, Square, NetSuite or CSV exports. A field that turns out to be absent is requested a single time, and the reply is remembered. These rules are written in `data_sources.md`, a reference file of the inventory-planner skill in Anthropic's Small Business plugin, which lives under `small-business` in the anthropics/knowledge-work-plugins repository on GitHub.